In a trial teardown on a test cluster, the developer of a bioinformatics pipeline assistant removed both Helm charts of self-hosted Claude Managed Agents and found session pods still running, unable to reach the network.

That is the expected result of this order. The dispatcher, which gives each session its own sandbox pod, created those sandboxes, and `helm uninstall` does not stop them. They lose their network access instead. The sandboxes have to be deleted before the charts are.

Start by scaling the dispatcher to zero, then delete the warm pools and the claims:

```bash
kubectl -n cma scale deployment/cma-dispatcher --replicas=0
kubectl -n cma delete sandboxwarmpools --all
kubectl -n cma delete sandboxclaims --all
```

A Google Kubernetes Engine (GKE) cluster needs one further command:

```bash
kubectl -n cma delete sandboxes --all
```

Every session loses its files in an uninstall, so any results worth keeping are copied out before these commands run.